The Salesflare connector for Claude includes eight tools that write to the Salesflare CRM (customer relationship management system), arranged as four pairs. New records are made with the create tools and existing ones are changed with the update tools, covering accounts, contacts, opportunities and tasks:

```
create_account       update_account
create_contact       update_contact
create_opportunity   update_opportunity
create_task          update_task
```

Writing follows the permissions of the connected Salesflare user.